**Remove button for the automatic copy**

**Remove**, under **Import history** in **Settings > Import & export**, undoes the automatic copy of earlier third-party sessions in Claude Desktop on 3P. It deletes the copied sessions and the projects copied with them, and the app won't copy them again later. In version 20.24353.0 or later, **Remove** also deletes a project's memory notes along with the project, but it keeps any project in which you started a chat, a task, or a Code session.